A property manager named Reza has Claude draft a long tenant newsletter in Outlook, complete with a table of fees and bullet points. He presses the button that opens the draft and asks himself what that click reports back.

In Outlook, Claude for M365 adds four details to the metrics it sends to Anthropic when a user presses the button that opens or inserts an email draft Claude wrote, provided the draft isn't already saved in the mailbox. They are the size of the draft's HTML, given as one of five ranges; whether it has a table; whether it has a bulleted or numbered list; and whether the add-in changed how the draft's lines are written to fit Outlook's size limit.

Reza's unsaved newsletter would register a size range, a table, and a list. The size is reported as a range, not as an exact figure.